Legacy ZDR, Anthropic's legacy zero data retention arrangement, applies to Claude Code when the tool is used with API keys from a Commercial organization. A Commercial organization is one under Anthropic's Commercial Terms of Service, as distinct from a consumer Claude account. One category of data is exempted: if metrics logging is enabled in Claude Code, productivity data such as usage statistics falls outside Legacy ZDR and may be retained.